Spotting trends across weeks' worth of meetings at once, and getting concrete recommendations based on them, takes more than a simple summary. Customized reports that did both took the place of simple summaries for the customers of one meeting intelligence platform. A Claude customer case study attributes these reports to Claude's analysis capabilities as used inside tl;dv, the product that delivered them.